**Q: My understanding is that the corporate-legal plugin needs old minutes to draft new ones, but that I can supply them after the initial setup. Correct?**

Correct on both points. The board-minutes skill in Anthropic's corporate-legal plugin (claude-for-legal repository) requires seed minutes, which are prior minutes that teach it your house format. The cold-start interview asks for 5–6 prior board or committee minutes from closed meetings only, nothing currently active. It wants one full-board set and one committee set if you have both formats.

If you have no shareable minutes at setup, add them later with:

```
/corporate-legal:cold-start-interview --module board
```

The board-minutes skill will also prompt you for them if they are missing.